List project collaborators in the Claude Compliance API answers a successful request with status 200 and a JSON object that has three top-level fields: `data`, `has_more` and `next_page`. In this sample, `data` contains one individual user with the `admin` role, and `has_more` is true, so more records exist beyond this set.

```json
{
  "data": [
    {
      "granted_at": "2019-12-27T18:11:19.117Z",
      "role": "admin",
      "type": "user",
      "user_id": "user_id"
    }
  ],
  "has_more": true,
  "next_page": "next_page"
}
```